Working with templates for Zoom Phone settings involves four OAuth scopes, each ending in `:admin` or `:master`. Creating a new template calls for `phone:write:setting_template`, reading one template's details calls for `phone:read:setting_template`, changing a template calls for `phone:update:setting_template`, and listing templates calls for `phone:read:list_setting_templates`. These are the entries under Setting Templates in `granular-scopes.md`, the scope reference in the OAuth skill of the Zoom plugin in anthropics/knowledge-work-plugins.